**Q: I put a `CLAUDE_CODE_RESUME_` variable in the extension's `environmentVariables` setting and nothing changed in the VS Code chat panel. Should I set it in VS Code's environment instead?**

Moving it won't help. Variables whose names begin with `CLAUDE_CODE_RESUME_` have no effect in the chat panel of the Claude Code VS Code extension, whether you set them in VS Code's environment or through the `environmentVariables` setting.

If your goal is to control what happens after a window reload, use the `continueAfterReload` setting. By default, Claude continues a step that a reload interrupted within the last hour, apart from some cases such as another Claude Code process having the session open. Unchecking the setting makes Claude wait for you.